`strict: true` combined with `eager_input_streaming: true` on the same Claude API tool has a specific behavior on Claude Opus 5.6 and Claude Sonnet 5.6. The eager setting normally removes buffering, so that tool input streams in fragments as it is generated. On these two models, a tool with both settings is still checked, and its input can arrive all at once at the end.

```json
"eager_input_streaming": true,
"strict": true
```